**Q: Am I right that Zoom RTMS lets me capture meeting audio without a bot joining as a participant?**

Yes, that's correct. The `zoom-rtms` skill in the partner-built Zoom plugin for Claude states that Zoom Realtime Media Streams (RTMS) does not require a meeting bot to capture the media plane, meaning the live media itself. Rather than having automated clients join meetings, your app uses RTMS to collect media data directly from Zoom's infrastructure. The skill highlights this point for meetings, webinars, and Video SDK sessions, describing access to their live media "without participant bots". The transport is a WebSocket-based protocol built on open standards.